**`date`, `organization_id` and `terminal_type` in Claude Code usage records**

`date`, `organization_id` and `terminal_type` give context to every record of the Claude Code Usage Report (Claude API, beta endpoint `GET /v1/organizations/usage_report/claude_code`). `date` is the UTC day that the metrics cover, written as an RFC 3339 timestamp at midnight UTC. `organization_id` identifies the organization that owns the usage. `terminal_type` names the type of terminal or environment in which Claude Code was used.

```json
"date": "2025-08-08T00:00:00Z",
"organization_id": "12345678-1234-5678-1234-567812345678",
"terminal_type": "iTerm.app"
```